**Ran the security check on my Claude Managed Agent, but the settings look identical afterwards. Did it fail silently?**

Unchanged settings are the expected result. `/claude-api managed-agents-secure`, a subcommand of the `claude-api` skill bundled with Claude Code, compares an agent on Claude Managed Agents (beta) with the guide "Secure your Managed Agents deployment" and applies no fixes. What it produces is a report with three parts: each setting to change along with its recommended value, the questions that only you can answer, and a list of what it did not read. Making the changes is up to you. Go through the recommended values, answer the open questions, and note the unread items, since the check did not examine those.